A portfolio controller at an investment fund has cleaned up a manufacturer's figures and worries that, somewhere in all the relabeling and adjusting, a total stopped adding up or two sheets now disagree. The datapack-builder skill in the investment-banking plugin of Anthropic's financial-services repository ends its normalization phase with Step 2.5, a data integrity check covering those risks. Claude confirms, using formulas, that subtotals sum correctly. It verifies that the balance sheet balances, which the skill states as Assets = Liabilities + Equity. It checks that cash flow ties to the changes in the balance sheet, and it cross-checks numbers across tabs for consistency. Any discrepancy is flagged for investigation. The skill treats data accuracy as a zero-tolerance standard for errors in the Excel workbook it produces.